**A conversation about tidying up a Claude Managed Agents workspace**

Priya had a list of finished Managed Agents sessions on her screen and asked whether the nightly job should remove them.

"What would it call?" Tom asked.

She pointed to the two methods in the SDK's beta namespace:

```
client.beta.sessions.archive(sessionId)
client.beta.sessions.delete(sessionId)
```

"I thought archiving was the gentle option," she said. "We could bring a session back if we needed it."

Tom told her that there is no unarchive. An archived session becomes read-only and stays that way. Deleting goes further and is permanent.

"So neither can be undone. Why keep the sessions at all, then?"

He explained that a session left in place after its run is the user's debugging record in the Console session viewer. When someone asks next week why an agent took a certain step, that record is what they open. Archiving or deleting should happen only when the user explicitly asks for it, not as an automatic last step of every run.

Priya removed the two calls from the job and then raised the older resources. "We have an agent definition and an environment from the prototype. Can the script archive those?"

"Check first whether anything still starts sessions from them," Tom said. Archiving an agent or an environment is permanent as well, and once it is archived, new sessions cannot reference it. Code that still created sessions against the prototype agent would have nothing usable to point at, with no way to reverse the archive.

They left the sessions untouched and put the agent and environment on a list for their owners to confirm.